`/api/signature` is the backend endpoint that the example in the Zoom plugin's "Custom Meeting UI (Web)" guide calls for a signature. The browser POSTs JSON containing `meetingNumber` and `role: 0`. A response that is not OK causes a `signature_fetch_failed:${res.status}` error; otherwise `signature` and `sdkKey` are read from the JSON body.

```javascript
const res = await fetch('/api/signature', {
  method: 'POST',
  headers: { 'Content-Type': 'application/json' },
  body: JSON.stringify({ meetingNumber, role: 0 }),
});

if (!res.ok) {
  throw new Error(`signature_fetch_failed:${res.status}`);
}

const { signature, sdkKey } = await res.json();
```